**Q: Okay, I've defined my extraction tool for Claude. Do I just paste the raw text as the user message, or does the prompt need something more?**

The April 2024 Claude Cookbook recipe on JSON extraction with tool use adds two things to the raw text. First, it wraps the input in XML-style tags, such as `<article>` for the summary example or `<document>` for the entity example. Second, it ends the prompt with a sentence telling Claude which tool to call by name. In Python, with the article's text in `article`, the prompt looks like this:

```python
query = f"""
<article>
{article}
</article>
Use the `print_summary` tool.
"""
```

The entity recognition example follows the same layout with `<document>` tags and closes with "Use the print_entities tool." In both cases the name in the instruction matches the tool's `name` value.